When bot code written for one version of Zoom's Linux Meeting SDK refers to `withoutloginuserJoin` and another version calls that field `withoutLoginUserJoin`, the fix is either an `#ifdef` or an update to the code. The Zoom plugin in the anthropics/knowledge-work-plugins repository uses this pair of names to illustrate a change type it calls a struct field rename, which its Meeting SDK Linux scenarios guide counts among the breaking changes that commonly come with SDK updates.